A test input such as "Create a Python function to extract the AWS account ID from an ARN" needs a consistent place to live so that code can feed it to a prompt for Claude. Storing the description under a `"task"` key in a JSON object, and listing those objects in an array, provides that structure:

```json
[
    {
        "task": "Description of task"
    }
]
```

This array of task objects is the evaluation dataset format in the prompt evaluation lesson of Claude Academy's "Claude with Google Cloud's Vertex AI" course.